# How to control a subagent's tools and MCP servers (TypeScript Agent SDK)

These steps apply to a subagent configured in code with the `AgentDefinition` type.

**1. Choose the starting tool set.** Leave `tools` out and the subagent gets all tools available to subagents. List tool names in `tools` to define the set yourself. To preload a Skill, put its name in `skills`, which is the field for that purpose.

**2. Remove what the agent should not call.** `disallowedTools` takes tool names to disallow, along with patterns that work on whole MCP servers:

- `mcp__server` or `mcp__server__*` drops all tools of the named server.
- `mcp__*` drops all MCP tools, whichever server provides them.

**3. Attach MCP servers.** `mcpServers` is an array of `AgentMcpServerSpec` values, and each value covers one server. Use a string to name a server configured at local, project or user scope. Use a record to map one server name to its config, typed as `McpServerConfigForProcessTransport`, the union `McpStdioServerConfig | McpSSEServerConfig | McpHttpServerConfig | McpSdkServerConfig`.

```typescript
import type { AgentDefinition } from "@anthropic-ai/claude-agent-sdk";

const triage: AgentDefinition = {
  description: "Use to sort incoming bug reports",
  prompt: "You label and summarize bug reports.",
  mcpServers: ["tracker"],
  disallowedTools: ["mcp__deploy__*"]
};
```

Here `tracker` is an already configured server, and no tool from the `deploy` server remains available.

**4. Keep `createSdkMcpServer()` servers out of the agent definition.** Such a server goes in the `mcpServers` field of `Options`. From SDK v0.3.327 on, a server object placed in the agent's own `mcpServers` is ignored, and the SDK emits a `CLAUDE_SDK_AGENT_IN_PROCESS_SERVER` warning.